**`None` in three arguments of `client.beta.agents.update`**

The Python SDK's `client.beta.agents.update` gives `None` a different effect depending on where it appears in a Claude Managed Agents (beta) agent update:

```python
cleared_agent = client.beta.agents.update(
    agent.id,
    description=None,
    metadata={"team": None},
    multiagent={"type": "multiagent_20261001", "workflows": None},
)

print(f"Description: {cleared_agent.description}")
```

As the value of `description`, it clears the description. As the value of a `metadata` key, it deletes that key, here `team`. As the value of `workflows` in the `multiagent` delegation block, it resets the setting to its default, which turns dynamic workflows on. `agent` is an existing agent.